Two years ago, an environmental education nonprofit set out to chart every program, every campaign and every audience in one push. The folder of half-finished spreadsheets has not been opened since. Samir, the new program analyst, wants to try again with Claude and wonders how to avoid a repeat.

What happened is a common pitfall. When organizations try to visualize everything simultaneously, the effort often becomes overwhelming and gets abandoned.

Samir's safeguard is to keep the scope small. He asks Claude for a single dashboard on the organization's most important program, uploading its data as a CSV file. He then updates that dashboard regularly until doing so is part of the quarterly routine. More programs, deeper analysis and audience-specific reports come only after the updates feel effortless.